Eight nearly identical blocks sit in the config file of a subtitle-cleanup tool, because its author pasted the same approval setting under every built-in tool by hand. Claude Managed Agents makes that repetition unnecessary. The prebuilt toolset `agent_toolset_20260401` accepts an optional `default_config` object, shaped `{ "enabled": bool, "permission_policy": {...} }`, which is applied to all of its tools. A permission policy decides whether calls run, wait for approval or are judged by the server. Where one tool must differ, an entry in `configs` overrides the default for that tool alone:

```json
{
  "type": "agent_toolset_20260401",
  "default_config": { "enabled": true, "permission_policy": { "type": "auto" } },
  "configs": [
    { "name": "web_fetch", "enabled": false },
    { "name": "web_search", "enabled": false }
  ]
}
```

The shared setting now lives in one place, and only the two exceptions are listed.